# Decision guide: controlling which tools the model is offered

The Claude beta Messages API has several objects that shape a large tool list. Choose by what you need to change.

**You want a tool search tool.** Two variants exist, each with one fixed `name` and two accepted `type` strings.

| Variant | `name` | `type` |
|---|---|---|
| BM25 | `tool_search_tool_bm25` | `tool_search_tool_bm25_20251119` or `tool_search_tool_bm25` |
| Regex | `tool_search_tool_regex` | `tool_search_tool_regex_20251119` or `tool_search_tool_regex` |

Optional fields do not separate the two. Both take `cache_control`, `defer_loading`, `strict` and `allowed_callers`, an array drawn from `"direct"`, `"code_execution_20250825"`, `"code_execution_20260120"` and `"code_execution_20260521"`.

**You want one setting for all tools of an MCP server.** Use `default_config` inside the `mcp_toolset`, the object that configures that server's tools. It accepts the optional booleans `enabled` and `defer_loading`.

**You want an exception for a single MCP tool.** Add an entry to the toolset's `configs` map under the tool's name. It offers the same two booleans and overrides the default:

```json
{
  "type": "mcp_toolset",
  "mcp_server_name": "calendar",
  "default_config": {"defer_loading": true},
  "configs": {"list_events": {"defer_loading": false}}
}
```

**You want to take a tool away partway through a conversation.** Send a `tool_removal` block (`BetaRequestToolRemovalBlock`). Its `tool` field names a tool or an MCP toolset that was declared in the request's `tools` or defined earlier in `messages`. The model stops being offered that tool from that point in the conversation onward.